**Worked example: finding things again in a Claude Code session**

Priya is using Claude Code 2.1.191, released June 24, 2026, to finish a refactor and review a colleague's pull request.

*She clears too early.* Priya runs `/clear`, then realizes that the earlier conversation held the plan for the remaining files. She types `/rewind`. Version 2.1.191 added support for resuming a conversation from before `/clear` was run, so she can return to that point.

*She needs an older answer.* During the morning she used `/btw` several times. Version 2.1.187 (June 23, 2026) added ←/→ arrow navigation to that command, and she steps back through the earlier answers until she reaches the one she wants.

*She checks a workflow.* In the `/workflows` agent detail view she presses `f`, the status filter that 2.1.186 (June 22, 2026) introduced.

*She tidies her setup.* Opening `/plugin`, she sees plugins that she has not used recently, surfaced for cleanup since 2.1.187. The Installed tab also has the "Skills" section that 2.1.186 added.

*She reviews pull request 412.*

```text
/review 412
```

On her version this uses the same review engine as `/code-review medium`, a change made in 2.1.186. The behavior did not last: 2.1.202 (July 6, 2026) changed `/review <pr>` back to a fast single-pass review. After upgrading to that release, Priya would request the multi-agent review at a chosen effort level with the form `/code-review <level> <pr#>`:

```text
/code-review medium 412
```